**Is cleaning up a Linked billing test user list harmless?**

*I've always treated tester lists as access control for future sign-ups only. If I remove someone, their existing links keep working, I assume?*

They don't. Taking a person off a Linked billing app's **Test users** list ends every connection to your app that this person approved. The effect can reach beyond test setups: while a live app is in a change review, meaning Anthropic is reviewing a change to it, the ended connections can include one to a customer's organization. Before removing anyone in the Claude Console, consider which organizations they linked, particularly during such a review. This behavior is part of Claude Platform OAuth, which is in beta.